# How to print Claude's text as it arrives with the Python Claude Agent SDK

A terminal tool built on the Claude Agent SDK for Python can show Claude's reply while it is still being written. Three pieces make this work: one option, a chain of type checks, and your own handling of the text.

**1. Turn on partial messages.** Pass `include_partial_messages=True` to `ClaudeAgentOptions`. From then on, `query()` yields `StreamEvent` messages, each holding a raw API event as it arrives. The usual `AssistantMessage` and `ResultMessage` objects still come through alongside them.

**2. Filter down to text.** The checks are nested. Confirm that the message is a `StreamEvent`, read its `event` field and test the event's `type`, then keep only `content_block_delta` events whose `delta.type` is `text_delta`. Those events hold the text chunks.

**3. Use each chunk.** Print it without a newline and flush so it appears at once.

```python
from claude_agent_sdk import query, ClaudeAgentOptions
from claude_agent_sdk.types import StreamEvent
import asyncio


async def stream_response():
    options = ClaudeAgentOptions(
        include_partial_messages=True,
        allowed_tools=["Bash", "Read"],
    )

    async for message in query(prompt="List the files in my project", options=options):
        if isinstance(message, StreamEvent):
            event = message.event
            if event.get("type") == "content_block_delta":
                delta = event.get("delta", {})
                if delta.get("type") == "text_delta":
                    print(delta.get("text", ""), end="", flush=True)


asyncio.run(stream_response())
```

`StreamEvent` is imported from `claude_agent_sdk.types`, while `query` and `ClaudeAgentOptions` come from `claude_agent_sdk`.

A `StreamEvent` never holds the text so far. It carries a raw Claude API event, so each `text_delta` is only the newest piece. Printing works here because the terminal keeps earlier output on screen. If the program needs the running text as a string, append each `delta.get("text", "")` to a variable of your own.